The MindMeister MCP server, which connects a MindMeister mind map workspace to an AI assistant, lets an authorized assistant run planning frameworks in visual form. The examples MindMeister names in its Claude marketplace listing are SWOT, OKRs, lesson plans, meeting agendas and concept maps, and the list ends with "and more," so these five are examples and do not exhaust what it covers.